**Q: What can my page listen for from Zoom Virtual Agent?**

Six events, as listed for the web by the virtual-agent skill in the Zoom plugin, a partner-built Claude plugin for Zoom integrations:

- `open`
- `close`
- `show`
- `hide`
- `engagement_started`
- `engagement_ended`

The first four share their names with control calls in the skill's web lifecycle. The two engagement events are written in lowercase with an underscore. In that lifecycle, listeners are registered after the page has waited for `zoomCampaignSdk:ready` or `waitForReady()`, before control calls are executed, and they are removed during page teardown.